**What the Zoom plugin's Team Chat reference is for**

`references/team-chat.md`, part of the rest-api skill in the partner-built Zoom plugin for Claude (GitHub repository anthropics/knowledge-work-plugins), is intended for endpoint discovery and inventory of the Zoom Team Chat API. It distinguishes its own role from that of a neighboring directory, `../examples/`. According to the file, that directory should be used for orchestration patterns and should not be treated as the canonical source of path names.